**Q: I just took over as Primary Owner of our Claude Enterprise org. Where's the switch for memory, and can I use it to enable memory for two teammates who haven't bothered?**

The organization-wide switch is in Organization settings > Capabilities. Owners and Primary Owners on Claude Team and Enterprise plans can turn memory on or off there for everyone, and it is on by default.

It won't enable memory for your two teammates, though. The switch controls whether memory is available. While it's on, each user manages their own memory setting, and owners can't turn memory on for individual users. Ask your teammates to check their setting in Settings > Your Claude and turn it on themselves.